**Conduct and security in claude-tag-plugins**

The anthropics/claude-tag-plugins project, a GitHub repository of plugins that connect @claude to SaaS services, follows the Contributor Covenant Code of Conduct. Its CONTRIBUTING.md names opensource@anthropic.com as the enforcement contact for that code. For reporting security issues, the same file does not describe a procedure itself and points readers to the repository's SECURITY.md file.